**Changing the top-level `system` value on Amazon Bedrock**

The top-level `system` value of a `converse` call holds the system prompt, the text that sets Claude's role. On Amazon Bedrock it can be changed between requests, but not partway through a single `messages` list. In this Python example, two requests carry different prompts, and each prompt belongs to its own request:

```python
response = client.converse(modelId=model_id, messages=messages, system=[{"text": first_prompt}])
response = client.converse(modelId=model_id, messages=messages, system=[{"text": second_prompt}])
```